**Glossary: identifiers and secrets in organization webhooks**

These terms belong to organization webhooks, a beta feature of the Claude API that sends events about your organization to an endpoint URL.

**`webhook-id`, `webhook-timestamp`, `webhook-signature`.** Anthropic puts these three headers on every delivery, as the Standard Webhooks specification describes. The signature can be checked with any Standard Webhooks library, and an event deserves trust only after that check.

**Event `id`.** This value identifies an event and matches the `webhook-id` header. A repeated delivery of the event keeps it unchanged, so receivers deduplicate on it.

**Signing secret.** Each endpoint has a `whsec_`-prefixed secret for verifying signatures. Replacing it with `POST /v1/organizations/webhooks/{webhook_endpoint_id}/regenerate_signing_secret` invalidates the previous one at once. Retries of older events also switch to the new secret, so the receiver must be updated without delay.

**Organization tab.** This part of the Claude Console's Webhooks page (platform.claude.com/settings/webhooks) lets someone with the `admin` organization role manage endpoints for encryption key events and customer-owned storage events without the Admin API. It displays the signing secret once, either on creation of the endpoint or on replacement of the secret.

**`limit`.** A list from `GET /v1/organizations/webhooks`, or `client.beta.organization.webhooks.list()` in the Python SDK, holds up to 20 endpoints unless `limit` raises the number, to a maximum of 100.

**`has_more`, `last_id`, `after_id`.** These three control paging. A response with `has_more` set to `true` has another page, which you request by sending that response's `last_id` as `after_id`. An organization that has registered nothing receives `{"data": [], "has_more": false}`.